A custom `upstream.allowed_ips` list becomes the whole set of addresses that the MCP tunnel proxy on Claude Platform (research preview) will dial. With just one new CIDR in it, as below, the defaults `10.0.0.0/8`, `172.16.0.0/12` and `192.168.0.0/16` no longer apply:

```yaml
upstream:
  allowed_ips:
    - <new-cidr>
```

Every private range that an upstream MCP server still depends on has to be written into the list explicitly in `config/mcp-proxy.yaml`.